**Q: Claude Desktop is showing "Claude may stop connecting to some older servers" at the top of the window. Did something break? Does it mean one of our servers failed a test?**

No on both counts. That Claude Desktop notice is an advance warning of a security change, and nothing is broken. It appears even when none of your organization's servers is affected, so seeing it tells you nothing about whether a particular server needs work. If you open the notice's **Details** window, its title reads either **Some servers may need an update** or **An upcoming change for some servers**. Both titles belong to the same notice. To find out whether you have anything to fix, your HTTPS and SSH servers have to be checked separately.